You edited a Model Context Protocol (MCP) server's code and closed the Claude Desktop window to test the change. That does not count as a restart, since Claude Desktop has to be fully quit and then reopened. Server code edits call for a client restart in any MCP client, and so do configuration edits. When you want to iterate quickly while developing, the tool to reach for is the interactive testing UI named MCP Inspector.